To confirm that incoming notifications really come from Anthropic, a developer on a game-studio support bot has started writing his own hashing routine, plus a clock check to turn away old messages that someone might resend. The bot runs on Claude Managed Agents.

The SDK already does this work. For Managed Agents webhooks, the HMAC-signed POSTs sent when a resource changes state, the beta method `client.beta.webhooks.unwrap()` performs three jobs in one call. It verifies the signature, rejects payloads more than about 5 minutes old, and returns the parsed event. It should be used instead of hand-rolled verification.

In Python with Flask, his routine shrinks to:

```python
client = anthropic.Anthropic()

event = client.beta.webhooks.unwrap(
    request.get_data(as_text=True),
    headers=dict(request.headers),
)
```

The request headers go through untouched, and the body is the raw one. The signing secret is read from the `ANTHROPIC_WEBHOOK_SIGNING_KEY` environment variable.